**Letter to a new teammate: which Claude models can be held to a schema**

Welcome. You asked when our code may rely on Claude returning schema-valid data, so here is the short account.

The Claude API groups two features under the name structured outputs. JSON outputs (`output_config.format`) control the format of the reply, and strict tool use (`strict: true` on a tool) holds that tool's inputs to its schema. You won't find a tool to declare for this, because it is an enhancement to the Messages API's response format and tool parameter validation. Valid, parseable output is promised for responses that finish normally.

Support by family looks like this:

| Family | Versions |
|---|---|
| Claude Opus | 5.6, 5.5, 5, 4.8, and the earlier 4.7, 4.6, 4.5 |
| Claude Sonnet | 5.6, 5.5, 5, and the earlier 4.6 |
| Claude Haiku | 5.5, 4.5 |
| Claude Fable | 5.2, 5.1, 5 (not in a CMEK organization) |
| Claude Mythos | 5.2, 5.1, 5 (not in a CMEK organization) |

The last two rows need care. In a CMEK organization, Claude Fable and Claude Mythos models offer neither strict tool use nor JSON outputs. A request to them there should leave out both `strict` and `output_config.format`, and our own code has to validate what comes back.

One number is worth remembering if you work on the agent with the large tool catalog. A request to Claude Opus 5.6 or Claude Sonnet 5.6 can have up to 256 strict tools, so count the tools that set `strict: true` before you add another batch.